Six months ago Kenji, a hobbyist server builder, opened a pull request proposing a change to the Model Context Protocol (MCP). No group ever took it on, and he has just found the pull request closed. He assumes the idea was turned down.

It was not. Under the Specification Enhancement Proposal (SEP) process, the Core Maintainers mark a SEP `dormant` when it has gone 180 days without a sponsor, and its PR is closed. Dormant is different from `rejected`, the status for proposals the Core Maintainers declined. Kenji can revive his SEP by finding a sponsor, meaning a working group or the Core Maintainers agree to back it, and reopening the pull request. The SEP then returns to `draft` status.